A lawyer who asks to "build the contracts schedule", or who mentions a "disclosure schedule", "schedule 3.X" or a "material contracts list", is making the kind of request that one skill in Anthropic's claude-for-legal corporate-legal plugin was written for. The same skill applies whenever disclosure schedules are being drafted. The user supplies a purchase agreement path or pastes in the agreement's Material Contract definition, and calls the skill, material-contract-schedule, with this command:

```
/material-contract-schedule
```